A freelance web developer, Carmen, set an environment variable so that Claude Code would keep its configuration in one folder under her home directory. Oddly, every client project seems to start with a fresh configuration, as if nothing were shared.

The cause is the tilde. Her `CLAUDE_CONFIG_DIR` value starts with `~`, and Claude Code does not expand a `~` at the start of that variable. The result is that each project gets its own config folder rather than one common folder in her home directory.

Claude Code 2.1.352 added a warning at startup for exactly this case, so on that version Carmen is told about the problem when she launches it. The release added the warning only; the `~` is still not expanded. To share one folder, she should write a path that doesn't begin with `~`.